The Activity Feed can hold its own record of who made a Security posture attestation in claude.ai, separate from the attestation that Anthropic stores for the security control. That record never includes the comment, which is the written answer saved with the attestation. It is not deleted when someone clears or replaces the attestation. Deleting the person's account or the organization does not delete it either.